`/research-synthesis` is the slash command that invokes the research-synthesis skill in Anthropic's Design plugin (repository anthropics/knowledge-work-plugins). The skill file gives its usage as:

```
/research-synthesis $ARGUMENTS
```

The skill's frontmatter also carries an argument hint that indicates what to supply after the command:

```
argument-hint: "<research data, transcripts, or survey results>"
```